To resume work on a tracked project, an AI assistant first needs the project's context. The Claude marketplace plugin Saga — Project Tracker for AI Agents supplies that context in one tool call, which gives a full overview and a natural language summary. Its listing labels the feature "Dashboard," and the tool that the assistant calls is named `tracker_dashboard`.